**Blank agent** is one starting point offered when you create an agent in the console of a self-hosted Claude Managed Agents server. Reach it by selecting **Agents** in the sidebar and clicking **Create agent**. Enter a name, then click **Create agent** again to open the agent's page. From there, click **Start session**, select an environment, and click **Create session**. The session's page opens, with a message box at the bottom.